**Your own call record, and why restarts need it**

Your own record of started calls is what to consult before starting a tool call after a client restart, in a Claude Managed Agents session with async tools. The in-memory set of handled event IDs comes back empty, and the history also lists calls that were already answered. If a call is in your record, send its result when you have it. If its work was lost, send an error result stating that the outcome is unknown.